**Did the latest check cover everything or only the changes?**

After merging a rewrite of her game studio's login code, Mei wants to know whether the vulnerability check that followed looked at the whole project or just the files she touched.

In Claude Security (beta, Enterprise plans), the answer is in the Activity tab. It shows whether Claude ran a full scan or an incremental one, with the specific changes that were scoped. Either kind is possible for a follow-up scan, meaning any scan after the first baseline. Claude checks for changes, reviews them, and determines the scope from their risk, their complexity and the scan effort. Depending on the settings, the scope and how long it has been, it may choose full or incremental. Mei opens Activity, finds the scan that followed her merge, and reads its type and scoped changes there.